**Claude Code exits with "Administrator policy requires a Cloud gateway sign-in on this machine". How do I work out what to remove?**

Read the rest of the message. From v2.1.284, it names the credential the session is configured with, where that credential is set, and the step that removes it. With `ANTHROPIC_API_KEY` set in your shell, it reads:

```text
Administrator policy requires a Cloud gateway sign-in on this machine, but this session is configured with an API key from ANTHROPIC_API_KEY, which a gateway machine does not accept.

To continue: unset ANTHROPIC_API_KEY (or run in a shell without it), then run claude and sign in with /login.
```

In that case, unset the variable or open a shell that lacks it, start `claude`, and run `/login`. For a different credential, follow the steps your message lists.